A signed-in worker using Sana from Workday in Claude can get a personal Workday onboard card, built from a single agent query that returns details including their name and job title. Only two things should set this off: the user asking for their Workday onboard card, or the user running the skill by name. The name to run is `workday-onboard`.